**My skill's deploy script asks "Target environment:" and waits. Surely the agent can just type the answer in?**

It can't, and the script will hang indefinitely. For scripts bundled in an Agent Skill, avoiding interactive prompts is a hard requirement of the agent execution environment, not a style preference. Agents operate in non-interactive shells, so they have no way to respond to TTY (terminal) prompts, password dialogs or confirmation menus. This is the failing pattern:

```
$ python scripts/deploy.py
Target environment: _
```

Remove the prompt and take the value through a command-line flag, an environment variable or stdin. With a flag, the agent supplies everything up front:

```bash
python scripts/deploy.py --env staging --tag v1.2.3
```

If the agent leaves out `--env`, print a clear error that lists the valid options.